**Q: I blocked several Microsoft 365 write tools in Claude. My understanding is that the December 9 rollout leaves those blocks alone. Right?**

Yes. Anthropic's Claude changelog says saved settings are kept when the off-by-default Microsoft 365 connector write tools begin turning on starting December 9. A tool that is set to Blocked stays Blocked, and the same holds for a blocked connector. The gradual rollout reaches only write tools that are off by default and that no admin has blocked. Those tools will turn on with "Always ask" for eligible Team and Enterprise organizations that first added the connector before November 9.